# Session log: MCP server events in Claude Code without tool search

This annotated log follows a Claude Code session in which tool search is off, so MCP tool definitions load upfront into the cached start of each request. The same rules apply where tool search is unavailable, such as on Google Cloud's Agent Platform models earlier than Opus 4.5, Sonnet 4.5, and Haiku 4.5.

**09:00, conversation resumed.** A remote server is still connecting when the first request is sent. The transcript recorded its tool definitions, so the request includes them as recorded. The server then connects with the same tools, and the tool list stays as it was.

**09:20, a stdio server's process exits.** The developer did nothing to cause this. The server's definitions are unchanged in the next request, so the prompt cache is kept.

**09:45, the remote server drops and reconnects automatically.** Its definitions stay unchanged. A request happens to go out during the reconnect, though, and this conversation hasn't listed `WaitForMcpServers` yet, so that request adds the tool. The cache is invalidated once.

**10:10, the remote server drops and reconnects again.** `WaitForMcpServers` stays listed for the rest of the conversation, so nothing is added this time and the cache is kept.

**10:30, a dynamic tool update adds tools.** New definitions enter the request and the cache is invalidated. A new server connecting would have the same effect.

**10:50, the developer disables a server in `/mcp`.** This removes tools on purpose, so their definitions leave the request and the cache is invalidated. Removing a tool with a deny rule produces the same result.